**Decision guide: when a `/tabular-review` cell goes to `needs_review`**

In the `/tabular-review` skill of the corporate-legal plugin (GitHub repository anthropics/claude-for-legal), `needs_review` is the cell state indicating that a human must make the call. Several situations lead there, most of them in the normalization pass that Claude runs after the sub-agents have returned their rows.

**Is an `answered` value missing from the column's options list?** This check applies to `classify` columns, whose answers are drawn from a predefined list. The outlier has two possible outcomes: re-classification or a bump to `needs_review`.

**Is a `date`, `duration` or `currency` value formatted differently from its neighbors?** Format inconsistency is handled by normalizing the column.

**Is such a value implausible?** A 99-year term or a $1 cap is flagged as `needs_review`.

**Does the stored quote fail against the document?** When a quote is composed, paraphrased, reconstructed or cannot be located at the cited span, the skill directs three actions:
- Downgrade the cell to `needs_review` and put `quote_mismatch` in its notes.
- Flag the entire column.
- Expand the spot-check to the rest of the column instead of assuming that the other rows are clean, since a single fabricated quote justifies a wider check.

This follows from one of the skill's stated limits: it does not pretend a paraphrase is a quote.

**Could the document not be read at all?** It still gets a row, filled with `needs_review` and accompanied by a note. The skill does not silently skip documents, so everything the user pointed at is represented in the table.

The skill also says of itself that it does not replace reading the documents and that its role is to tell the reviewer where to look.